A second bucket isn't always needed for Safety Cases and Transcripts (readable prompt and response copies) on Claude Platform. The bucket you chose under **Sealed Safety Data storage** can be picked again, either during the first save or afterward. The condition varies by provider: on Google Cloud Storage the Data retention page must show the setting, and on Amazon S3 the bucket must be able to receive those items. In Enterprise Frontier Safeguards (EFS, in beta), the setting where you pick it is **Safety Case and Transcript storage**.